**Strategy objects under `context_management` in `anthropic_models`**

`clear_thinking_20251015`, `clear_tool_uses_20250919` and `compact_20260112` are the context management strategies listed in the `anthropic_models` data source of the Anthropic Terraform provider. None of them is a plain Boolean. Each is a nested object under `items.capabilities.context_management`, and each carries its own read-only Boolean called `supported` that says whether the model supports that strategy.

```
items.capabilities.context_management.clear_thinking_20251015.supported
items.capabilities.context_management.clear_tool_uses_20250919.supported
items.capabilities.context_management.compact_20260112.supported
```